The design for an internal "what is everyone working on" report at an advertising agency pulls from many places: activity events, chats, uploaded files, projects, sessions, and the list of users. The agency is on Claude Enterprise, and the developer needs to know which credential to request and from whom.

The Compliance API serves this data, and the credential for full access is a Compliance Access Key. Full access means the Activity Feed (the record of who did what and when) plus chats, files, projects, sessions, users, organization metadata, and organization settings.

The primary owner or an organization owner creates the key, and does so in claude.ai, not in Claude Console. Such keys begin with `sk-ant-api01-...`. A Console Admin API key would not do for this report, because the content and directory endpoints require scopes that only a Compliance Access Key can carry.